**Q: Once the Coinbase connector is added to Claude, I can have Claude place a trade for me, or at least preview one, right?**

A: No, neither is possible. The Coinbase connector listed in the Claude marketplace has read-only access to your Coinbase account. Its listing says so directly: "Access is read-only; to preview or place trades, use the Coinbase app." That covers previewing a trade as well as placing it. What you can do in Claude is view information, such as balances, portfolios, past orders, fees, products and market prices. If you look up a price in Claude and decide to trade, you do the preview and the trade itself in the Coinbase app.